**Q: A teammate says `AlreadyExists` on the namespace is always safe to ignore. We uninstalled a Claude Enterprise MCP tunnel stack and are reusing `mcp-tunnel`. Is he right?**

Not always. The error is harmless only when nothing from the removed install remains among the namespace's Secrets. Check with:

```bash
kubectl -n mcp-tunnel get secrets
```

Look for any Secret of that install that existed before you stored the new connect token. Leftovers matter because the setup component keeps a certificate authority (CA) that it finds in the namespace. If the list shows one, switch to another install name that contains `mcp-tunnel`, then create that namespace and store the connect token again. Should your first attempt have created `tunnel-connect` in the old namespace, delete that Secret.